**I expected a top-level field like a pagination cursor, but I can't find one. How does a paused Claude response tell me that it can continue?**

The signal is nested under `stop_details`. With Resumable Messages, a Claude API beta that uses the `resumption-2026-10-08` header, a paused response carries a `resumption` object with a type and a token:

```json
"stop_details": {
  "type": "max_tokens",
  "resumption": { "type": "available", "token": "Er0BCkYIBxgC..." }
}
```

The full path to the resumption token is `stop_details.resumption.token`. The neighboring `type` tells you whether to go on: as long as `stop_details.resumption.type` is `"available"`, send another resuming request with that response's token. A resuming request can pause too, so check every response. The feature is intended for long responses, and a short one might not get a token.